`messages.create` on the synchronous `Anthropic` client sends one request to the Claude API from the Anthropic Python SDK. The returned message keeps its answer as blocks in `message.content`, so code tests `block.type == "text"` before it reads `block.text`.

```python
from anthropic import Anthropic

client = Anthropic()

message = client.messages.create(
    model="claude-opus-5-6",
    max_tokens=1024,
    messages=[{"role": "user", "content": "Hello, Claude"}],
)

for block in message.content:
    if block.type == "text":
        print(block.text)
```